Several limits keep the analysis delegate of the commerce-agents merchant agent (GitHub repository anthropics/commerce-agents) bounded. The run as a whole is held by `analysis_timeout_s`, `max_analysis_iterations` and `max_delegate_calls_per_turn`. An individual query is held by `analysis_query_timeout_s` and by `cap_analysis_table`, which applies `max_analysis_rows` and `max_analysis_table_chars`. Responsibility for the read-only role and for merchant scoping rests with the backend. Ahead of execution, any SQL that is not a single comment-free SELECT is rejected by `check_analysis_sql`.